When a query hits a permission error on a table, or a column is PII-restricted, a company data analysis skill generated with Anthropic's data plugin is meant to offer a workaround for the first case and an alternative approach for the second, under Access Issues. Frequent errors appear under Common Mistakes, each paired with an explanation and the correct approach, and Performance Tips completes the set. Together these three parts make up Troubleshooting in the data-context-extractor skill's template, in the anthropics/knowledge-work-plugins repository.